Credentials that span multiple workspaces leave a choice you must make explicitly for Messages API requests on Claude Platform, and it matters for Enterprise Frontier Safeguards (EFS) because a wrongly routed request can succeed without it. A Developer API key limited to one workspace involves no such choice, as its scope settles the workspace. When a Workload Identity Federation rule spans several workspaces, name the target during the federation token exchange with `workspace_id`. With a credential valid for more than one workspace, send the `anthropic-workspace-id` header.